Sofia, a front-end developer at a museum, is sketching a table of skills for a staff portal. She needs to know which columns she can fill before the backend call to the Claude API is wired up.

The example 200 response of the List Skills endpoint, `GET /v1/skills`, shows what a Skill object in the `data` array looks like:

```json
{
  "id": "skill_01JAbcdefghijklmnopqrstuvw",
  "created_at": "2024-10-30T23:58:27.427722Z",
  "display_name": "display_name",
  "latest_version_id": "latest_version_id",
  "source": {
    "type": "custom"
  },
  "type": "skill",
  "updated_at": "2024-10-30T23:58:27.427722Z"
}
```

Seven fields appear: `id`, `created_at`, `display_name`, `latest_version_id`, `source`, `type` and `updated_at`. Two of them need care. `source` is an object, so an origin column reads `source.type`, which is `"custom"` here. The top-level `type` is a separate field, with the value `"skill"`.